Receiving `invalid_grant` from a token refresh changes a user's status in an app built on Sign in with Claude (beta): the app should consider that user signed out from that point. The rule is the same whether the user unlinked the app, logged out of all devices on claude.ai, or the refresh token expired or was replaced. The way back is a new sign-in with offline access, the approval that lets the app keep its access.